The Model Context Protocol (MCP) specification keeps its release date when an SDK runs late, and the late SDK is not moved to a different tier automatically. What does happen is escalation and disclosure: two groups, the SDK Working Group and the Core Maintainers, are brought in, and the slip is recorded in the release guidance. This handling covers missed beta milestones and missed stable milestones alike, and it is the job of the MCP release managers.